**Total beginner here. How long is the Claude Code setup, and how do I get a session going?**

Installation takes just minutes, according to Anthropic's article on the benefits of agentic coding, and Claude Code works in your terminal or IDE. Once it is installed, navigate to your project directory and run this command to start a session:

```
claude
```

Claude Code then analyzes your project structure and identifies your framework and language patterns, preparing itself to work with your specific development environment. The article also notes that Claude Code asks for your approval before it makes any file changes.